"Update the policy" is not accepted as a description of how to close a gap between a new regulation and a company policy. The fix has to be named concretely, in the manner of "add a paragraph on X". That standard governs the "Change needed" entry that Claude fills in for each gap when it runs `policy-diff`, the skill in the regulatory-legal plugin of Anthropic's claude-for-legal repository that compares a regulatory change with an indexed policy library.